Claude has to delete Cloud Storage objects individually when a Google Cloud connection in Claude Tag's federated agent access lists a bucket's XML API path as `/example-reports/`, because a bulk delete goes to `/example-reports?delete` and that request falls outside the prefix. Shortening the entry to `/example-reports` isn't the answer, since it would then match other buckets too, `example-reports-private` for example. The entry under **Path prefixes** must therefore keep its trailing slash.